**Q: Setting up SSO for our Claude for Government tenant. Is there any way to confirm it works, and does anything get validated when I save?**

Yes on both counts. Claude for Government release 2026.09.16.1 added a Test sign-in button to the Single sign-on settings on the tenant portal's Identity and access page. A tenant admin can use it to check their own sign-in through their identity provider.

Validation on save depends on the protocol. For OIDC single sign-on, release 2026.09.16.1 added a check of the Issuer against what your identity provider publishes. For SAML single sign-on, release 2026.09.15.1 added more checks of your identity provider's signing certificate. Both kinds of check run when you save the single sign-on settings.